**A progress panel that stays blank, a client that gives up**

Two things deserve a check after switching to `claude-opus-5-6`. A panel fed by streamed summaries has nothing to display while the model reasons, so give it another progress signal or use thinking titles (beta). LiteLLM and other clients that wait for text should get a longer timeout. The panel is empty because Claude Opus 5.6 holds each thinking summary until the reasoning is over.